**Answering a typosquat alert on a Claude API project**

A supply-chain scanner may raise a typosquat warning (a suspicion that a package imitates a well-known name) once a project upgrades to version 1.x of the `anthropic` Python SDK. The cause is a change in the SDK's HTTP layer, which no longer runs on `httpx`. It now runs on a fork that is actively maintained, comes from the person who first wrote `httpx`, and is published by Pydantic with 2.x version numbers. That fork is `httpx2`, and reviewers can check its home at `github.com/pydantic/httpx2`.